**Getting invoice values from a PDF into my own function**

*I planned to ask Claude for a prose summary, then regex out the total and due date to call my bookkeeping code. Feels fragile. Better way?*

Combine PDF support with tool use. A tool is something you make available for Claude to call, and tool inputs are the values passed in that call. With the invoice supplied in a `document` content block, Claude can extract specific information from it, such as the total and the due date, and use those values as tool inputs. That removes the step of mining a summary with regular expressions. All active Claude models, `claude-opus-5-6` among them, support PDF processing.